**Q: For a "choose up to two" list in MCP elicitation, I put `oneOf` inside `items`, copying my single-choice field. Correct?**

Switch it to `anyOf`. In form mode elicitation under the 2026-07-28 Model Context Protocol (MCP) specification, titled single-select enums use `oneOf`, while titled multi-select enums use `anyOf`. A multi-select enum has `"type": "array"`, can set `minItems` and `maxItems`, and takes an array as its `default`:

```json
{
  "type": "array",
  "title": "Color Selection",
  "minItems": 1,
  "maxItems": 2,
  "items": {
    "anyOf": [
      { "const": "#FF0000", "title": "Red" },
      { "const": "#00FF00", "title": "Green" },
      { "const": "#0000FF", "title": "Blue" }
    ]
  },
  "default": ["#FF0000", "#00FF00"]
}
```

Without titles, write `"items": {"type": "string", "enum": ["Red", "Green", "Blue"]}` instead.